`list_agents` and `send_to_agent` are tools of a Claude Managed Agents (beta) agent that don't apply to the advisor, the model consulted mid-turn for strategic guidance. The advisor is not a subagent, so `list_agents` leaves it out. `send_to_agent`, which sends a subagent a follow-up message, can't reach it either. Consulting it is reserved for the session's primary thread, and subagents have no access. Amazon Bedrock doesn't offer advisor models.